Banner Health is one of the largest nonprofit health systems in the United States. According to Anthropic's customer case study on the organization, it operates 33 acute-care hospitals, 400 clinics and a health plan with 1.2 million members. Banner has more than 55,000 employees and serves more than 3.5 million people across six states: Arizona, California, Colorado, Nebraska, Nevada and Wyoming.